**Source paths Claude Code refuses in a marketplace entry**

Several kinds of plugin source path stop Claude Code from installing or loading the plugin. Absolute paths, network-style paths and paths escaping via `..` are refused, as is, on macOS and Linux, any backslash after the opening `./`. In a marketplace fetched from a remote source such as git or a URL, a symlink resolving outside the marketplace directory is refused. So is a relative entry when the marketplace was added by direct URL to `marketplace.json`. The error says the marketplace entry path does not stay inside the marketplace directory.